While filling in the permissions for a new Zoom app, an IT administrator at a trade association is tempted to request nearly everything so that nothing breaks later. The staff have not yet agreed on exactly what the app will do for members.

These permissions are OAuth scopes, and the `/setup-zoom-oauth` skill warns against her plan. The skill is part of the partner-built Zoom plugin for Claude in Anthropic's knowledge-work-plugins repository. One of its listed common mistakes is "Asking for broad scopes before confirming the exact workflow." What it has Claude do instead appears as the third step of its workflow: identify the minimum scopes for the user flow. That step follows determining the app model and choosing the grant flow. For the administrator, this means confirming the exact workflow with staff and then requesting only the scopes that flow needs.